Governance work on a Claude pilot should proceed at the same time as access setup, Anthropic advises financial firms. That work covers three areas: model risk management, alignment with SEC/FINRA, and a data-privacy review (GDPR/CCPA). At the same stage, the firm has to configure custom data retention, audit logs, SCIM and single sign-on (SSO). All of this falls in Phase 1, "Lay the foundation," of the Claude adoption roadmap in Anthropic's guide "Claude for the financial industry."